**Two settings with similar names**

Sofia, an administrator at a publishing house, gets a ticket from an illustrator about design features in Claude. She finds a logged change with "design" in its name and nearly replies that Claude Design was switched. The entry concerns something else.

In the Claude Compliance API, `GET /v1/compliance/activities` returns `ClaudeOrganizationSettingsUpdated` activities with an `updates` array. An entry of type `artifact_type_design_enabled` records a change to the organization setting that lets members create Design, which is one of Anthropic's built-in Artifact types. That setting is separate from the Claude Design setting.

```json
{
  "type": "artifact_type_design_enabled",
  "previous_value": false,
  "current_value": true
}
```

This entry tells Sofia only about the Design Artifact type. Before answering, she should ask the illustrator which of the two is meant and check the Claude Design setting separately if needed.